**Incident exercise: the filter that let a chained command through**

This is a hypothetical scenario for teams running the Claude API bash tool (`bash_20250124`).

**Setup.** A build assistant executes Claude's shell commands directly on a developer workstation. Its only defense is a list of forbidden program names, compared with the first word of each command.

**Event.** A `tool_use` block arrives with this input:

```json
{"command": "ls build; ./cleanup.sh"}
```

The first word, `ls`, is not forbidden, so the whole line runs, script included.

**Finding 1: the wrong kind of list.** A blocklist is not sufficient. The handler needs an allowlist naming the executables it permits, and it must reject the shell operators `&&`, `|`, `;`, `` ` `` and `$()`. The `;` alone should have stopped this command.

**Finding 2: no isolation.** The team had assumed the API contained the command. It does not: bash is a client-side tool, the application executes every request locally, and Anthropic hosts no sandbox for it. Commands are untrusted model output and belong in a container, a VM or a restricted user account that the developer sets up, with timeouts and resource limits.

**Finding 3: no record.** Every command should have been logged.

**Corrected behavior.** A permitted command runs, and its stdout and stderr are returned combined in the `tool_result`. A refused or failed one is reported with the matching `tool_use_id` and the error flag, so that Claude can recover:

```json
{"type": "tool_result", "tool_use_id": "...", "content": "Rejected: the operator ; is not allowed", "is_error": true}
```